Code that relies on the position of values in Claude's structured JSON output is fragile, as the order is not fixed; look each value up by its key. The JSON to parse sits in the final `text` block of the Claude API response. Both steps come after a check that matters on Claude Opus 5.6 and Claude Sonnet 5.6, where a schema failure can arrive with HTTP 200: confirm first that `stop_reason` is `end_turn`.